**The "Complex Command" example**

"Complex Command" is the deployment example in the plugin-dev frontmatter reference for Claude Code slash commands, and it uses all common fields: `description`, `argument-hint`, `allowed-tools` and `model`. The body refers to its positional arguments as `$1`, `$2` and `$3` and checks cluster status with inline bash execution.

```markdown
---
description: Deploy application to environment
argument-hint: [app-name] [environment] [version]
allowed-tools: Bash(kubectl:*), Bash(helm:*), Read
model: sonnet
---

Deploy $1 to $2 environment using version $3

Pre-deployment checks:
- Verify $2 configuration
- Check cluster status: !`kubectl cluster-info`
- Validate version $3 exists

Proceed with deployment following deployment runbook.
```